**I'm new to Claude Managed Agents and working without an SDK. How can I see which sessions exist, and then look at just one of them?**

Both are plain GET requests over raw HTTP. `GET https://api.anthropic.com/v1/sessions` lists your sessions, and adding a session ID to the path returns the details of that one session. Each call uses the common headers for the Managed Agents beta, which you can keep in a bash array:

```bash
HEADERS=(
  -H "Content-Type: application/json"
  -H "x-api-key: $ANTHROPIC_API_KEY"
  -H "anthropic-version: 2026-10-21"
  -H "anthropic-beta: managed-agents-2026-04-01"
)

# List sessions
curl https://api.anthropic.com/v1/sessions \
  "${HEADERS[@]}"

# Get one session's details
curl https://api.anthropic.com/v1/sessions/$SESSION_ID \
  "${HEADERS[@]}"
```

Neither cURL command sends a request body.